**Planning refusal handling before choosing a platform**

Where the retry after a refusal lives depends on where Claude is called. On the Claude API, the `fallbacks` field (server-side fallback, in beta) lets the API try another model itself. One platform leaves that work to the application, through client-side fallback or a retry that the developer writes, and it rejects the field with a 400 `invalid_request_error` instead of ignoring it. That platform is Microsoft Foundry.